# Reading plugin activity from Claude Code's OpenTelemetry events

An organization can measure Claude Code plugins across its fleet in two ways. The Analytics API draws on Anthropic's records and needs no exporter. OpenTelemetry, the subject here, has Claude Code export events to the organization's own backend once an administrator configures an exporter. Each signal answers a different question about a plugin.

Installation comes first. `claude_code.plugin_installed` tells an administrator which plugins get installed and where they come from. Presence is a separate matter: `claude_code.plugin_loaded` is emitted at session start, once for each enabled plugin, so it shows how many sessions a plugin is active in.

Skill activity appears in `claude_code.skill_activated`, which records which skills activate and which plugin owns them. For plugin skills the event carries `plugin.name` and `marketplace.name`. By default both attributes are left out for plugins that are neither built in nor from official-tier marketplaces.

Hooks have a narrower signal. `claude_code.hook_plugin_metrics` shows what a plugin's hooks report, and only hooks in official-marketplace plugins produce it.

API spend is read from the cost counter, where `plugin.name` and `marketplace.name` are set when the active skill or subagent belongs to a plugin. For plugins whose names are subject to redaction, the counter's `plugin.name` is either `third-party` or the real name by default, and it becomes the real name when the environment variable `OTEL_LOG_TOOL_DETAILS` is `1`. The counter's `marketplace.name` stays absent for those plugins in both cases.